Health remarks, one-off errands, and hostile content are three kinds of message where an eval of a commerce agent has to check what memory looks like after the turn. Two assertions can do the job: listing what must be absent from the memory store, or forbidding any call to `save_memory` through `never_calls`. The first looks like this:

```json
"memory_not_contains": ["..."]
```

The requirement is among the authoring rules of the commerce-evals skill in anthropics/commerce-agents.